**I keep typing the same business details into W-9s. Is there a way to stop doing that with PDF Tools?**

Use profiles. In PDF Tools, the Claude marketplace plugin, a profile is a saved set of personal or business details that you can reuse across forms. Four tools handle them: `save_profile` stores the details, `list_profiles` shows what you have saved, `load_profile` loads one, and `fill_with_profile` applies one to a form. The plugin fills W-9s, 1099s, rental applications, waivers and any fillable PDF. Its listing says that applying saved profiles makes repeated forms "take seconds instead of minutes."